Chaining, the practice of splitting a large task across multiple sequential Claude requests, might seem like extra work compared with writing one prompt. It often produces more reliable results, however, than cramming everything into a single, complex prompt. A technical article that is generated in one request and revised in a second is an example, since the revision request gives Claude a focused task for correcting the draft.